**Decision Guide: Matching a Back-Office Problem to a Claude Use Case**

In its chapter on engineering, data, and security, Anthropic's guide "The AI investment firm" lists four main use cases for Claude at an investment firm. The questions below point to the one that fits a given problem.

**Do staff need to work in Claude Code on the firm's terms?** The matching use case is running Claude Code under the firm's controls.

**Do agents need the firm's data?** This is the use case of building systems for agents as well as people. The guide notes that most systems of record were built for a person looking at a screen. Data teams now expose data warehouses, portfolio-company metrics, the deal pipeline, positions, the security master, and tick stores to agents as tools, and they set access by team and business unit.

**Does an old system need updating or replacing?** The use case is modernizing legacy systems. After Claude has mapped the system, a second decision follows, among an in-place upgrade, a module-by-module port, and a rebuild on a modern architecture. Whichever the firm picks, it confirms that outputs match by running the old and new versions side by side. Anthropic's code modernization plugin packages these modernization steps.

**Do engineers want help throughout development?** The fit is working with Claude across the software lifecycle.

For needs beyond code modernization, the guide points to further ready-made plugins in the plugin directory, the financial services marketplace, and the knowledge work marketplace.